**Sharing a Zoom whiteboard and removing access**

Sharing a Zoom whiteboard with new users or with team chat channels takes a `POST` request, the operation called `AddAWhiteboardCollaborator`. Taking one person off the whiteboard uses `DELETE /whiteboards/{whiteboardId}/collaborator/{collaboratorId}`. Seeing who the collaborators are is a `GET`, and changing them is a `PATCH`. The share, list and update calls all target one path in the Zoom Whiteboard API, written with the singular noun in the Zoom plugin's reference: `/whiteboards/{whiteboardId}/collaborator`.